`user.interrupt` is a client-sent event in Claude Managed Agents that normally appears on the session stream twice, once queued with `processed_at` as `null` and once processed with a timestamp. There is an exception for a session that is paused at its budget. An interrupt sent in that state is accepted and ignored, and it never appears on the stream at all.